Setting thinking `display` to `"omitted"` in the Claude API removes the thinking text that would otherwise come before a streamed answer. With nothing sent ahead of it, the answer can begin sooner. The speed benefit applies to streaming. The price is unaffected, because the full thinking (the work Claude does before answering) is billed regardless of which `display` value a request uses.